A seaside hotel's developer has one set of instructions for building housekeeping rosters. Quick daily rosters will run on Claude Haiku and tricky holiday weeks on Claude Opus, and he wonders whether to look for the same flaws in both trial runs.

For an Agent Skill on Claude Platform, the testing question differs by model. On Claude Haiku, the fast, economical model, he asks whether the Skill provides enough guidance. On Claude Opus, the model with powerful reasoning, he asks whether the Skill avoids over-explaining.

The two checks pull in opposite directions, since instructions that work perfectly for Opus might need more detail for Haiku. A clean Opus run therefore doesn't settle the Haiku question. As the Skill is meant for both models, he aims for roster instructions that work well with each of them.